Three veterinary clinic chains use a practice management app built on Claude, and each chain has connected a storage bucket that it holds itself. The app's developer wants a nightly report of which buckets are registered for each chain, but she searches the Admin API for the word "bucket" and can't tell which resource applies.

The Admin API uses a different name: for Enterprise Frontier Safeguards (EFS) with a customer-held bucket and key, it calls these buckets External Storage. A platform lists a customer's registered buckets with this call, authenticated with an Admin API credential:

```
GET /v1/organizations/external_storage
```

To narrow the report to one clinic chain, she filters by that chain's user profile ID with `user_profile_ids[]`. The filter takes up to 10 IDs.